**Q: A teammate told me that returning an allow result without `updatedInput` from `canUseTool` makes Claude Code throw a validation error and block the tool. Still true?**

That describes older versions. Before v2.1.207, Claude Code rejected an allow result from the Claude Agent SDK's `canUseTool` permission callback when `updatedInput` was omitted, and it denied the tool call with a validation error. The current behavior is that an allowed tool runs with the input Claude requested unless you return a modified one.

If your application may still run against a Claude Code version earlier than v2.1.207, include the field and pass the input through:

```typescript
canUseTool: async (toolName, input) => {
  return { behavior: "allow", updatedInput: input };
};
```

The Python counterpart is `PermissionResultAllow(updated_input=input_data)`, returned from `can_use_tool`.